`client.Files.Upload` is the method in the Anthropic Go SDK that sends a file to the Claude Files API. It accepts a context and a params struct named `anthropic.FileUploadParams`. The method is not called `New` and not called `Create`. It needs SDK 1.65.0 or later and no beta header, since the Files API is out of beta.

```go
// f is an open file
meta, err := client.Files.Upload(ctx, anthropic.FileUploadParams{
    File: anthropic.File(f, "upload_me.txt", "text/plain"),
})
```